**Decision guide: where a number belongs in a hillclimb/v2 `state.json`**

Anyone writing an adapter for the hillclimb report, the step that produces `state.json` for rendering into `report.html`, has to place each number correctly. A variant here means one version of the system under evaluation.

**Is it a runtime measurement?** Describe it as a `PerfField`, `{ id, label?, unit? }`, in `perf_fields`. You may skip the array if the defaults suit you, because the renderer then uses `cost_usd`, `in_tokens`, `out_tokens`, `web_searches`, `tool_calls` and `latency_s`. Users of the built-in adapter can override the columns by writing `perf_fields` and `metrics` into `.claude/hillclimb/<flow>/_state.json`, which are passed through.

**Is it graded per example?** Put the values in `examples[].results`. The UI computes aggregates from those rows, so a copy of the same metric in a variant's `metrics` map is ignored.

**Does it exist only as a summary figure?** Use the variant's `metrics` map, `{ [metric_id]: number }`, which is reserved for summary-only metrics.

**Is it a count of failures?** It goes in the variant's `errors` field: `total`, `by_class` and `truncated`. Failed attempts from `errors.jsonl` and `status:truncated` rows are kept out of the means and surface as a "WARNING N not scored" badge.

**Is it a comparison with the baseline?** Store it under `paired`, keyed by split and then metric id, as a `PairedDelta` (a paired per-case delta). Its `significant` flag determines whether a cell is heat-tinted or left neutral.